**Claude Code tools for parallel work and planning**

`claude --worktree`, `/batch` and `isolation: worktree` are Claude Code's key tools for parallel work. `claude --worktree` uses the native git worktree support, and the Claude Code team calls running 3–5 sessions in parallel, each in its own worktree, the biggest productivity unlock. Shift+Tab, `/effort max` and `claude --name` are the key tools for planning, an area that covers plan mode, model choice and effort levels.